**Incomplete `thinking` blocks under the `resumption-2026-10-08` beta**

An incomplete `thinking` block carries no signature when a Claude API request has Resumable Messages enabled. Resumable Messages is the beta feature that lets a turn pause and then resume with a token, on models such as `claude-opus-5-6` and `claude-sonnet-5-6`. If a pause leaves a `thinking` block unfinished, its signature isn't there yet. It arrives when that block completes.